**Preference cookies on Anthropic's sites are optional extras, right? Which ones are there?**

They aren't optional. Anthropic counts site preferences as basic functionality, so its preference cookies are Necessary cookies and cannot be refused. Four first-party cookies carry the purpose "Preferences", and each one lasts 1 year. `CH-prefers-color-scheme` is used on anthropic.com, claude.ai and console.anthropic.com. Both `lastActiveOrg` and `console-sidebar-expanded` are used on anthropic.com and claude.ai. The fourth, `user-sidebar-visible-on-load`, is used on claude.ai. First-party here means that the cookie comes from Anthropic and not from an outside company.